JSON built from searched web content, but without any citations attached, is what Claude Opus 5.6 and Claude Sonnet 5.6 return when web search runs in a request that uses structured outputs. A research tool that needs schema-conforming output can use search this way on those two models. It cannot add source references by turning on the other feature, since the Claude API answers with a 400 error when structured outputs are paired with Citations.